A newsroom developer, Ingrid, shows reporters the links that an agent found online. Her loop reads a list of titles from every result entry, and it throws an error whenever an entry turns out to be plain text.

The `WebSearch` tool in the TypeScript Agent SDK returns a `WebSearchOutput` with `query`, `results`, `durationSeconds` and an optional `searchCount`. Entries in `results` come in two forms: a plain string, or an object with `tool_use_id` and a `content` array of `{ title, url }` items. Ingrid's loop has to tell them apart before reading `content`.

```typescript
type WebSearchOutput = {
  query: string;
  results: Array<
    | { tool_use_id: string; content: Array<{ title: string; url: string }> }
    | string
  >;
  durationSeconds: number;
  searchCount?: number;
};

function links(output: WebSearchOutput) {
  return output.results.flatMap((entry) =>
    typeof entry === "string" ? [] : entry.content
  );
}
```